"One question beats a silent wrong forecast" is the reasoning behind confirming a CSV's column mapping with the user before any numbers are computed. Headers are first matched loosely: date to transaction date or txn date, amount to debit/credit, and type to category or account type. The header row is then shown to the user for confirmation. This procedure is what the cash-flow-snapshot skill in Anthropic's Small Business plugin directs Claude to follow.